**Paging through a CRM ten rows at a time**

*New to agents:* My Claude API agent reads a long customer list through a tool that returns ten rows per page, then fetches details for one customer ID per call. It takes forever. Should I just return everything at once?

*Answer:* Return more, though probably not everything. A bigger page, and a detail tool that accepts several IDs in one call, let a heavy task finish in fewer calls. That matters because each model call pays its own time to first token. The counterweight is size: larger results mean more input tokens and a context that grows faster. Try a larger page and a multi-ID version of the tool, then compare them on your eval to find the balance for this workload.